Vague knowledge base titles such as "SSO Setup", "Dashboard Issue", "API Information", and "Import Problems" leave out what customers look for. Stronger versions add, in turn, the tool name, the symptom, the specific search terms, and the exact error message: "How to configure SSO with Okta", "Fix: Dashboard shows blank page", "API rate limits and quotas", and "Error: 'Connection refused' when importing data". These comparisons make up the title best practices of the `/kb-article` skill in Anthropic's customer-support plugin.